Hashtag suggestions in a short-video editing app come from the Claude API. Creators glance at them and move on, so the developer would accept slightly weaker suggestions for a shorter wait, provided the trade is visible first.

The fitting answer to "How much can quality drop?" in `/claude-api latency-optimize` is "Allow a quality drop". The default, "No drop", keeps only changes that score at least as well as today on the project's eval. This option also keeps faster changes that score lower, as a smaller model or lower effort might. Each one is reported with its score and its time beside those of today's setup.

The developer then picks what to apply, and if that final question goes unanswered, nothing is applied. The option requires an eval, since the question is skipped for a project that has none.